"Set benchmarks for the progress that matters to you" is the final part of AI Fluency for Scientists (beta) on Claude Academy. It notes that new models come out often and that their public scores say little about your own work. Learners build a personal, repeatable benchmark that tells them in minutes whether a new model is better at their tasks, and they decide in advance what they will do when it is.